**Minimum role and scope for checking ZDR eligibility**

Developer is the lowest role a credential can hold for the end-customer eligibility check, the Claude Platform step that determines which of your customers can be offered zero data retention (ZDR). Higher roles work too. Where the check runs decides the credential type. A workload authenticates with a token scoped to `workspace:developer`, issued through Workload Identity Federation, while a person at their own machine uses CLI sign-in.